An open-source note-taking plugin lets each user choose the cloud through which it reaches Claude. A contributor adds a pane that shows the model's reasoning as it streams and proposes labeling it "experimental" everywhere except Anthropic's own API.

The platform's status gives no reason for the split. The pane relies on streaming thinking summaries, where `display` is set to `"summarized"` in the `thinking` parameter and the summary arrives as `thinking_delta` events. That feature is stable on all seven platforms that support it:

- Microsoft Foundry
- Claude Models on Google Cloud (Google managed)
- Claude Models on Google Cloud (Anthropic managed)
- Amazon Bedrock
- Amazon Bedrock (bedrock-runtime)
- Claude Platform on AWS
- Claude API

The plugin still has to select a supported model, such as `claude-opus-5-6`, since the feature has its own list of supported models.